**Why filtering a security posture request fails**

A developer who wants only some of an organization's security controls cannot narrow the request with a query string. The Claude Compliance API's security posture endpoint, `GET /v1/compliance/organizations/{organization_id}/security_posture`, takes no query parameters, and adding any one of them gets the request rejected. The same rejection follows when the API key's parent organization does not have the Compliance API enabled, or when `anthropic-version` is omitted or names an unavailable version. That header is mandatory, while `x-api-key` is marked optional. In each of these cases the status code is 400.